**Which files a Linux Zoom meeting demo compiles for raw data and for events**

Raw data handling is covered by four files that are included only if needed: ZoomSDKRenderer.cpp, ZoomSDKAudioRawData.cpp, ZoomSDKVideoSource.cpp and ZoomSDKVirtualAudioMicEvent.cpp. The rest of the program is meeting_sdk_demo.cpp plus the listeners AuthServiceEventListener.cpp, MeetingServiceEventListener.cpp, MeetingReminderEventListener.cpp, MeetingParticipantsCtrlEventListener.cpp and MeetingRecordingCtrlEventListener.cpp. An `add_executable` call gathers them into `meetingSDKDemo`, the demo target of the Zoom Meeting SDK CMakeLists.txt template in the partner-built Zoom plugin's Linux reference (anthropics/knowledge-work-plugins).